**Audience** mappers and the **Custom audience mapping** take different URLs in a Keycloak realm for self-hosted Claude Managed Agents. An **Audience** mapper is added to each client scope, with the MCP server's URL in **Included Custom Audience**. The **Custom audience mapping** is on the **Advanced** tab of the deployment's client and maps the deployment's provider to the realm's issuer URL, for example `https://keycloak.example.com/realms/tickets`.